**Why a Claude Code session with agent teams starts in Code Mode**

A session that has agent teams enabled may open in Code Mode for a user who switched Code Mode on at some earlier point. That is the expected result of a Claude Code release that added support for turning Code Mode on with teams enabled. The release was Claude Code 2.1.326, which came out on November 16, 2026.